**Just sent my first customer-billed call and the reply looks like any other. What's the fastest way to confirm the charge landed on the test customer?**

Open the test customer's Linked platforms page in the Claude Console, at https://platform.claude.com/keys/linked-platforms. Within about a minute, it shows what your app has spent this month against the customer's cap. The ordinary-looking reply is expected: in the Linked billing beta of Claude Platform OAuth, a billed request that succeeds returns a normal Claude API response with nothing about who paid, so the Console is where you verify it. Sign in as a member of the customer's organization with the Admin or Billing role, since the page is open only to those members.